A paragraph that the model writes on turn 2 of a ten-turn run goes back to it as input on turns 3 through 10, so the developer pays for that paragraph again and again. Repeated billing of this kind is how agent loops on the Claude API work: every token of output re-enters as input on all later turns. The remedy lies in the prompt, which should ask for what the reader needs and drop length added for the appearance of thoroughness.